**How to draft a 1-minute research pitch with Skill 8**

Skill 8 (Integration and Synthesis), in the scientific-problem-selection skill of the Bio-Research plugin, supplies a four-line elevator pitch. Its guidance on storytelling helps in filling the blanks.

**1. Start from the story.** The skill's core principle is "Tell a compelling story with your choices", because humans love stories. List your project's six story elements first: setting (background and problem framing), problem statement, new idea or approach, iteration, conclusion (what you learned and/or what is now possible) and passion (authentic enthusiasm). Iteration means the loop "we wondered X → did Y → found Z → interpreted as W".

**2. Complete the first line:** "I'm working on [problem] because [why it matters]". Check the problem against Skill 8's standard. It should be clear, general enough to be interesting and tied to a broad principle, and specific enough to be distinctive and tractable.

**3. Name the gap:** "Current approaches are limited by [gap]". The setting of your story, which covers what is known and what gap or opportunity exists, provides this.

**4. State your angle:** "My angle is [approach] which is novel because [what's new]". Skill 8 classifies an angle as perturbation, measurement or theory, and as logic or technology.

**5. Finish with impact and advantage:** "This will [impact] and I have [advantage]".

**6. Rehearse.** Keep practicing until the pitch is natural, passionate and memorable, and hold it to one minute.